While reviewing a colleague's pull request to a Claude for Legal plugin, a maintainer notices that the new task instructions would lead to a wrong answer, yet the output is right because a plugin-wide safeguard corrects it. Is that good enough? The contributing guide in anthropics/claude-for-legal treats it as a "design smell." Its core principle is that `SKILL.md`, a skill's step-by-step instructions, encodes the right behavior, while the shared guardrails in the plugin's `CLAUDE.md` are the net. The skill should tell the model what to do directly, and the guardrails should catch what the skill missed. The guide's reason is that each rescue relies on the guardrail firing consistently. On a bad run, with a weaker model or a terser prompt, or with a future editor who reads only the skill text, "the rescue doesn't happen." She asks for the behavior to be written into the skill.